# Two keys added in Claude Desktop v6.28899.2

Administrators control Claude Desktop through managed configuration keys. Each key has an MDM name, used for plist or registry deployment, and an equivalent JSON shape, used in a local file or in bootstrap remote configuration. Release v6.28899.2 (2026-11-19) added two keys.

`sshHostSandboxUnavailable` shipped as a Beta enum. It sets what happens when the sandbox cannot start on an SSH host, and it accepts `warn` or `refuse`. `autoModeRules` shipped as an object holding the rules for Auto mode: four string arrays named `allow`, `soft_deny`, `hard_deny` and `environment`, plus a boolean named `classifyAllShell`.

The JSON form, for non-MDM users or Bootstrap, was:

```json
{
  "codeSurface": {
    "sshHostSandboxUnavailable": "<warn|refuse>"
  },
  "workspace": {
    "autoModeRules": {
      "allow": ["<string>"],
      "soft_deny": ["<string>"],
      "hard_deny": ["<string>"],
      "environment": ["<string>"],
      "classifyAllShell": "<boolean>"
    }
  }
}
```

Older app versions treated these keys differently depending on how they arrived. In served settings or a local configuration file, an older version skipped the key it did not know and applied everything else. A device profile was riskier. Older versions on Linux could refuse a profile containing any unknown key, and older versions on Windows refused a profile made up only of unknown keys. The settings made in Setup then stopped applying as well. For that reason the release notes told administrators to update every device before adding either key to a device profile.

Organizations whose settings came from a configuration server or the Admin Console had to set the two keys there. Placed in a device profile, the keys were dropped once the served settings applied.